The setup script for a recipe-planning agent worked on Monday and failed with a `409` when it was rerun on Tuesday. It loads kitchen guidelines into a Claude Managed Agents memory store (public beta), a collection of text documents that persists across sessions. The failure comes from how `memories.create` works: it creates a memory, meaning one text file, at the given `path`. When that path is already occupied, the call returns `409` with `memory_path_conflict_error`, and the error includes the `conflicting_memory_id`.

That ID identifies the existing memory, and `memories.update` is addressed by memory ID. In the Python SDK, with the ID from the error held in `conflicting_memory_id`:

```python
client.beta.memory_stores.memories.update(
    conflicting_memory_id,
    memory_store_id=store.id,
    content="Give all quantities in grams.",
)
```